**Q: QuickDesign CLI: how do I see who I'm signed in as, sign out, and change settings?**

Three commands in `@quickdesign/cli` cover this. `quickdesign whoami` shows the active user and the token's expiry, and it performs a live ping. `quickdesign logout` deletes the stored token. To inspect or change the config file, use `quickdesign auth config` with one of four subcommands: `show`, `get`, `set` or `path`.

For local development, for example, you can set `baseUrl` to a server running on localhost:

```bash
quickdesign whoami
quickdesign logout
quickdesign auth config show
quickdesign auth config set baseUrl http://localhost:3001   # local dev
```